Owen wrote instructions so the coding agent would follow his agency's brand rules. He has two worries: whether the agent actually picks them up, and what happens when marketing revises the rules next month.

Anthropic's AI-native SDLC playbook covers both for skills, the SKILL.md folders that tell Claude when and how to apply a policy. To check that a skill triggers, Owen asks Claude to do the relevant task phrased in several different ways and confirms that the skill loads every time.

When the brand policy changes, the skill is edited to match, and the policy owner signs off on that edit. Nobody has to push the update out to individual developers, because engineers get the new version automatically the next time they start a session.